**We believe our Safety Case is a misfire, though we might not finish checking this week. Is there an appeal form, or an extension?**

If you think a Safety Case is wrong, say so with the response itself: answer `no_violation`. In Enterprise Frontier Safeguards (beta), that is also the response for a false positive, where automated safety monitoring misread the intent or the content.

If you need more time, let your Anthropic account team know before the 7 calendar days run out. Telling them doesn't move the closing date, and the Safety Case still closes on time. A response can't be changed later, so send `no_violation` only after you have investigated.